While reviewing the question templates in Anthropic's Claude for Financial Advisors plugin, an operations analyst sees words in curly braces and needs to know what replaces each one. The templates are in `ask-caisey.md` and are addressed to CAISey, CAIS's assistant. They use four placeholders. `{household}` is the subject of the question. `{since}` is the start of the read's window. `{fund}` is a fund's name as Claude was given it, with its share class where one was given. `{missing}` is the fields the first answer did not state, in plain words. One template shows the last of these in use:

```
For the same positions, please give {missing}. Please name the household you are answering about.
```